**The `source: 'settings'` plugin marketplace source in Claude Code**

`source: 'settings'` is a plugin marketplace source that arrived in Claude Code 2.1.80 on March 19, 2026. A marketplace source tells Claude Code where a marketplace's plugin entries come from, and this one let users declare those entries inline in `settings.json`. The same release simplified plugin install tips to a single `/plugin install` command instead of a two-step flow.

```
source: 'settings'
```